**Two wishes for our coding agent: clear in decent-sized batches, and leave web search results alone. Can one config cover both?**

A single `clear_tool_uses_20250919` edit handles both. This is the tool result clearing strategy of Claude API context editing, in beta under the header `context-management-2025-06-27`. Add the optional `clear_at_least` to set a floor on the tokens cleared, and list tool names in `exclude_tools` to exempt them from clearing. In Python:

```python
context_management={
    "edits": [
        {
            "type": "clear_tool_uses_20250919",
            "clear_at_least": {"type": "input_tokens", "value": 5000},
            "exclude_tools": ["web_search"],
        }
    ]
}
```

Each clearing then removes at least 5,000 tokens, and `web_search` is excluded from it. The floor is useful with prompt caching, since clearing tool results invalidates cached prefixes.